On Claude Platform on AWS, Enterprise Frontier Safeguards (EFS, in beta) makes the customer the storage provider for all three data categories. These are Sealed Safety Data (prompts, responses, and model reasoning, encrypted in Anthropic's format), Transcripts (readable copies of prompts and responses), and Safety Correspondence (Safety Cases, Safety Notices, and Safety Case Responses). The stored data falls under the access policies and audit logging of the customer.